**Update Bundle and running sessions in Claude Tag**

Update Bundle, in Anthropic's beta Organization API, can change the `instructions` of a Claude Tag Bundle, an object that is attached to Slack channels or workspaces.

```
POST /v1/organizations/claude_tag/bundles/{bundle_id}
```

A change to the instructions affects sessions according to when they start. Sessions that start after the change use the new instructions. A session that is already running when the update is made keeps the instructions it started with.